Chat and Cowork unified, the setting for the new unified Claude experience on Enterprise plans, has two prerequisites at the organization level. Chat must be on because every conversation starts there, and Cloud code execution and file creation must be on because agentic work runs remotely. Neither Cowork nor Cowork in the cloud has to be on, and the unified experience is meant to replace both over time.